**Absent Records: Never Recorded Versus Never Collected**

A local copy of the Compliance API Activity Feed can lack an activity for two different reasons, and only one of them is under the client's control.

The first reason is that the activity was never recorded. Recording starts when the Compliance API is first enabled for an organization and is not retroactive, so no query can produce activity from earlier dates. Access Transparency events form the exception: for an organization enrolled in Access Transparency, they are recorded even when the Compliance API is off, and the feed may hold some that predate enablement.

The second reason is that the activity was recorded but the client stepped over it. This affects window polling, where each request covers the range from `created_at.gte` up to `created_at.lt`. Indexing takes up to 1 minute, and Security posture activities can take longer. When `created_at.lt` sits too near the present, the window closes before a late-indexed activity is queryable. The next window's `created_at.gte` then lies beyond that activity, and the sequence of windows drops it silently and permanently. The 1-minute figure is the documented indexing lag, so a poller should build it into its bounds as a firm margin.

Defenses against the second kind of gap work by reading some time ranges again. A client can widen every new window to overlap the preceding one by a few minutes, or it can schedule a reconciliation pass that periodically re-queries an older window. Recorded activities are retained for 6 years, which bounds how far back any query can reach. Either defense delivers repeats, and the client removes them by comparing the activity `id`.